Because the IAM roles on your Amazon S3 bucket accept just one Anthropic organization's ID, the connection for Enterprise Frontier Safeguards (beta) customer-owned storage has to be made from the organization whose workspaces will use that bucket. Sign in to the Claude Console there, go to Data retention, and choose **Organization** at the top. Under **Storage destinations**, click **Connect storage** to start or **Finish setup** to pick up where you stopped. The Console's record of the bucket is called a storage destination.